**Q: Dropping old screenshots always kills prompt caching, doesn't it? That's what I've heard about rolling buffers.**

Only the naive version does. A rolling buffer keeps a computer use agent's newest screenshots and replaces older ones with placeholders. If it removes screenshots one at a time as they age out, the prompt prefix changes on every turn and the cache is invalidated continuously. Anthropic's May 2026 guide to computer and browser use with Claude says this is how rolling buffers earned their reputation for breaking caching. Its fix is batch pruning: the prefix stays byte-identical for several turns, invalidates once when a batch is removed, and then stays stable again.